**Q: One of our Workspaces still has External Storage attached, yet Terraform shows `none` for its safeguards storage. My reading is that our zero data retention applies anyway. Correct?**

Correct. In the Anthropic Terraform provider's `anthropic_beta_workspaces` data source, `items.inference_data_privacy.safeguards_storage` shows where the data retained by Anthropic's safeguards systems for the Workspace goes. `none` there means that the organization's zero data retention applies, even if External Storage is still attached, so the attached storage does not contradict the value. The other two possibilities are `external`, which sends the data to the External Storage named by `external_storage_id`, and `internal`, which means no External Storage. One caveat covers all of `safeguards_storage`: a recent change may not have taken effect yet.